**Model requests to leave the sandbox in the TypeScript Agent SDK**

Even with the sandbox enabled, the model in a TypeScript Agent SDK session can by default ask to execute a command outside it. The request takes the form of `dangerouslyDisableSandbox` set in the tool input, and the permissions system handles it from there. Whether such requests are allowed depends on a `SandboxSettings` boolean in the `sandbox` option of `query()`. That boolean is `allowUnsandboxedCommands`, and leaving it out gives the same result as writing `true`:

```typescript
sandbox: {
  enabled: true,
  allowUnsandboxedCommands: true // the default
}
```